**Q: Someone mentioned Anthropic sends fellows to work inside nonprofits. What's that program, and is there an option for shorter help?**

That program is Claude Corps. Anthropic is placing 1,000 early-career fellows in at least 400 US nonprofits, where they build with Claude alongside the staff. Hosts range from large organizations to small local teams, among them food banks, art museums, and veteran support organizations. For shorter engagements, Anthropic said on October 26, 2026 that it was planning to extend Claude Corps through a partnership with Taproot. Under that plan, nonprofits would be matched with experienced pro bono consultants for shorter, project-based work. As of that date it was a plan and had not been described as launched.